**If I kick off a Claude batch at 9 a.m., can I promise my manager the results by 10?**

Probably, but don't make it a promise. The Message Batches API processes every batch as fast as possible, and most batches finish in under 1 hour. "Most" is not "all", though. The firm boundary is 24 hours: a batch that hasn't completed processing by then expires.

Processing can also be slowed by current demand and by your own request volume, and when that happens you might see more requests expire at the 24-hour mark. A fair thing to tell your manager is that results typically arrive within the hour, that they can take longer, and that some requests might expire without completing.